What counts as important? A parking-app team runs a single Claude Sonnet 5 call that both finds bugs and chooses which to post, with the instruction "report important problems." A wrong time-zone label on receipts went unmentioned, and the team disagrees about whether the model erred.

Qualitative terms like "important" are the pitfall when Claude Sonnet 5 has to self-filter in one pass. The model might apply the stated bar faithfully and withhold findings that it judges to fall below it. The advice is to make the reporting threshold concrete, for example:

```text
report any bugs that could cause incorrect behavior, a test failure, or a misleading result; only omit nits like pure style or naming preferences.
```

Under that wording the time-zone label qualifies as a misleading result, while a complaint about a variable name is a nit that can be left out.